**What to restart when the browser extension won't connect**

A developer whose Claude Code won't link up with the browser has two things to restart or update: the extension in Chrome, which comes first, and then Claude Code. Someone having the same trouble with Claude Desktop also begins by restarting or updating the extension. The extension in both cases is Claude in Chrome.